A platform engineer has colleagues who each swear by a different coding assistant, and every new model seems to bring a long purchasing process. He wants one shared route to the models without forcing one tool on everyone. Delivery Hero faced the same problem and, as a Claude customer case study describes, centralized access on Google Cloud, which hosts Claude and other AI models as a managed service. In front of that platform it placed LiteLLM, a proxy that routes engineers' requests to the best available models regardless of which coding tools they prefer. Engineers get all Google Cloud models hooked up to their own tools. Rodrigue Schäfer, Delivery Hero's Vice President of Platform, described the gain in speed: "This combination lets us move forward with the newest models. Otherwise, we might need to wait several months."